Document classification, information extraction, translation and drafting from complex multilingual sources were consuming a growing share of staff time at a European digital bank that was scaling quickly. Much of this essential work was still done by hand and was slow. Anthropic's customer story identifies the bank as N26 and presents these manual workflows as the problem that N26 set out to re-engineer with Claude so that service quality could keep pace with growth.